Showing text as it arrives helped a friend's chat product, so the maker of a birdwatching field-notes app copies the idea for her Claude API calls and marks the slowness ticket as solved.

In the `/claude-api latency-optimize` workflow, that ticket would stay open. No technique counts as a win by default, and this explicitly includes caching, streaming and limits. Workloads differ, so her friend's result proves nothing about field notes.

Two pieces of evidence are needed, both gathered on her own workload. The project's eval, its test of answer quality, has to show that quality held. A measurement has to show that the wait fell, with the current setup and the streaming version timed in the same run. With only one of the two in hand, the change is not called a win.